**Can I read the 404 body from the Access Transparency inclusion endpoint to tell "not yet" apart from "never"?**

No. On the beta transparency log, both cases get the same `404`, and the response does not say which one applies. It only tells you that the latest published checkpoint, the signed commitment to the log's entries, does not cover the position you sent.

What separates the cases is where your `leaf_index` came from. If it is the `transparency_log_leaf_index` on an event the Compliance API's Activity Feed served, a covering checkpoint is published shortly, so wait briefly and retry. If it is a position the feed never served, nothing promises that any checkpoint will ever cover it. Tracking the origin of each index in your own code lets you decide whether retrying makes sense.